**A file that stops short, and one that cannot be edited**

Mei is migrating an old Windows inventory system with an agent on the TypeScript Agent SDK. A huge export file appears to end partway through, and the agent can open a legacy settings file but is refused when it tries to change it. She wants her logs to explain both cases.

The `"text"` variant of `FileReadOutput`, the `Read` tool's result, has a field for each. `truncatedByTokenCap` is true when a whole-file read was auto-paginated because it exceeded the token cap, so `content` is only a partial first page. `notText` says why the `Edit` tool would refuse the file, with one of `utf16be`, `utf32le`, `not_utf8`, `nul` or `utf16le_odd_length`. Both fields are optional.

```typescript
import type { FileReadOutput } from "@anthropic-ai/claude-agent-sdk/sdk-tools";

function warn(out: FileReadOutput) {
  if (out.type !== "text") return;
  if (out.file.truncatedByTokenCap) console.log("First page only");
  if (out.file.notText) console.log(`Edit would refuse: ${out.file.notText}`);
}
```